While reviewing network logs, a platform engineer named Hanna noticed that Claude Code made a warm-up connection at startup, even though her team had already set the variable meant to cut out nonessential traffic. She wondered whether a second switch was needed.

Updating is enough. The variable she already uses, `CLAUDE_CODE_DISABLE_NONESSENTIAL_TRAFFIC`, gained wider reach in Claude Code 2.1.290, released on October 5, 2026. That version changed it to also skip the startup connection warm-up, in addition to what it covered before.

Hanna's steps are short. She runs `claude --version` on the team's machines to see which version is installed, brings any older installation up to 2.1.290 or later, and leaves `CLAUDE_CODE_DISABLE_NONESSENTIAL_TRAFFIC` set as it was. With the variable in place on those versions, the warm-up at startup is skipped.